To stop links printed by Claude's own programs from becoming fetchable on Claude Platform, single out the client tool that runs those programs. With a tool called `run_code` defined in the request's `tools` array, add this web fetch entry beside it:

```json
{"type": "web_fetch_20260318", "name": "web_fetch", "url_sources": {"client_tool_results": {"type": "except", "tools": [{"type": "tool_reference", "name": "run_code"}]}}}
```

This excludes just that one tool. Any other client tool can still return Claude's words, for instance in an error message quoting them, so the complete exclusion is the `url_sources` setting `"client_tool_results": {"type": "none"}`.